`https://` routes are the option in a Claude Enterprise MCP tunnel for networks that need encryption past the proxy. A route carries a request over the final hop, from the proxy that has decrypted it to the MCP server. With `http://`, that hop is unencrypted, and the tunnel's TLS session doesn't cover it. Using `https://` routes requires a certificate authority (CA) setting in the proxy settings.